**policy-monitor's standards for voice, disclosure and placement**

The `policy-monitor` skill in the `ai-governance-legal` plugin (anthropics/claude-for-legal) sets standards for the AI policy text Claude suggests. Claude is to read the actual policy document and match its voice and style. Disclosure language must be readable by the affected party, such as an employee or customer, and not just legally accurate. Every suggestion names the section it should be added to. Where the right section doesn't exist, Claude suggests creating it and drafts the header.